**Q: I assumed that posting one plugin ID to a Claude Tag bundle's plugins endpoint would add it to the ones already there. Is that how `plugin_ids` works?**

No. In the Claude API's beta Update Bundle Plugins endpoint for Claude Tag (`POST /v1/organizations/claude_tag/bundles/{bundle_id}/plugins`), `plugin_ids` replaces the Bundle's whole Plugin list. Sending a single ID leaves the Bundle with only that Plugin. The field is an optional array of strings, or null, and it behaves in three ways:

- An array of IDs becomes the Bundle's new, complete list.
- `null` or an empty array `[]` clears the list.
- Leaving `plugin_ids` out of the body changes nothing.

To add a Plugin while keeping the others, send the existing entries back together with the new one. Be careful with code that serializes a missing value as `null`, because `null` empties the Bundle's list while omission leaves it alone.